Idle sessions aren't spared, and neither is a coordinator's session where the agent happens to be running a command: their sandboxes end when the agent is paused on a self-hosted Claude Managed Agents server, along with those of the agent's active sessions. The loss isn't reversed later. Lifting the pause restores no processes, no logs, and no files that lived outside a `/workspace` volume.